**Why the policy save isn't in the CSV**

After Claude Desktop began handling permissions differently for his analysts, an operations manager at an energy company asked an Owner to export the audit logs from the Enterprise Admin Console. He searched the CSV file for the policy edit and found only events like invitations and role changes.

The file isn't broken. The exported audit log leaves out some administrator changes, such as new API keys and saves of the Claude Desktop configuration and permission policies. The Compliance API's Activity Feed is the audit record that includes these changes, but only starting when the Primary Owner turns on the **Compliance API** switch under **Organization settings > API**. A save made before that moment isn't recorded there.

To capture future saves, the Primary Owner turns the switch on, after checking its effect elsewhere: it starts recording in every organization under the same parent organization.